**Capacity planning note: which numbers bound a Claude Opus 4.5 workload with extended thinking**

A team forecasting token use for Claude Opus 4.5 on the Claude API has several settings in view, and only one of them is a ceiling. Extended thinking, the deprecated mode in which a request sets a fixed thinking budget, takes that budget in `budget_tokens`.

*Use `max_tokens` for the worst case.* It is the hard limit. The budget has a floor of 1,024 tokens, but nothing stops thinking when the budget is spent, so actual use can land below the figure or above it. A spreadsheet that treats `budget_tokens` as a cap rests on a number that the API doesn't enforce.

*Check how high the budget may go.* Ordinarily it has to be smaller than `max_tokens`. Interleaving, where Claude thinks between tool calls, changes this: one budget then covers every thinking block in an assistant turn, so it may be set above `max_tokens`, as far as the model's context window.

*Record effort as a second input.* Claude Opus 4.5 supports effort, and it works together with the budget. Claude Mythos Preview, Claude Opus 4.6 and Claude Sonnet 4.6 support effort too. Claude Haiku 4.5 doesn't, so a forecast for that model has no effort column.

*Count cache writes when budgets move.* Altering `budget_tokens` makes cached messages miss, and cached tools and system prompts can miss as well. A conversation on Claude Sonnet 4.6 with a breakpoint in the first message shows the pattern. The first request at a 4,000 budget wrote 1,370 tokens, and the second at 4,000 read them back. A third at 8,000 read nothing and wrote 1,370 again. The forecast should either hold the budget steady across a conversation or include a fresh write for each change.